For anyone weighing `curl` against a dedicated tool for Claude API list endpoints, paging is a point of difference. One option paginates those endpoints automatically, so the developer does not have to manage the pages. That option is `ant`, Anthropic's command-line tool, which exposes each Claude API resource as a subcommand and handles list pagination itself.